**Q: Our gateway emits one `anthropic-beta` header per feature flag. We're about to route traffic to Claude Models on Google Cloud (Google managed). Anything to change first?**

Yes, change the gateway so that it merges the names. Claude Models on Google Cloud (Google managed) reads a single `anthropic-beta` header and ignores any others, which means betas listed in the extra headers never take effect. Output such as this would enable only what is in the one header that gets read:

```http
anthropic-beta: feature1
anthropic-beta: feature2
```

Have the gateway join the names with commas instead:

```http
anthropic-beta: feature1,feature2
```

Your current style works on the Claude API because it reads every `anthropic-beta` header, and the merged form is valid there too. Also confirm that the platform accepts each beta you use, since not every platform accepts every beta.